**A mixed-model service that can migrate only part of its calls**

Consider a service that sends quick questions to `claude-haiku-4-5-20251001`, legacy jobs to `claude-opus-4-5-20251101` and everything else to `claude-sonnet-4-6`, all through the Claude API with thinking turned on. Only the Claude Sonnet 4.6 calls can switch to adaptive thinking. The other two models, Claude Haiku 4.5 and Claude Opus 4.5, have no adaptive mode, and Claude Opus 4.5 is also deprecated. Until those calls are pointed at a model with adaptive thinking, they stay on extended thinking and continue to send `budget_tokens`.